**Where do vault secrets physically live on a self-hosted Managed Agents server?**

*New to this. When I add a vault credential, where does the secret value go, and can it go to the secret manager we already run?*

Out of the box, a self-hosted Claude Managed Agents server keeps the secrets of vault credentials in its own database. You can change that by adding a `secret_store` section to the server's settings file. From then on, the secret of each new vault credential is written to your secret manager under a name prefix that you reserve for the server, and the database holds only a reference to it. The supported managers are AWS Secrets Manager, Google Cloud Secret Manager, Azure Key Vault and HashiCorp Vault. Pick the settings once: after a change to `type` or `prefix`, for example, the server can't find earlier secrets until you restore the old values.